**Why telling Claude usually replaces starting its sentence**

Stronger instruction following and greater model intelligence mean that a developer can usually get the desired output by asking for it. Before that progress, a common Claude API technique was to hand Claude a partial assistant message to continue from, known as a prefilled response or prefill. Most of its use cases no longer require it. On the last assistant turn it is also unavailable for Claude 4.6 and later models and Claude Mythos Preview, where such requests fail with a 400 error. Earlier models keep accepting it.